**Q: I maintain our team's Claude Code setup. Which in-session commands let me check hooks, MCP servers, permission rules and settings separately?**

A: Claude Code has a dedicated command for each:

| Command | What it shows |
| :- | :- |
| `/hooks` | The hook configurations that are active |
| `/mcp` | Connected MCP servers and the status of each |
| `/permissions` | The resolved allow and deny rules in effect right now |
| `/status` | The active settings sources, including whether managed settings are in effect |

Pick by symptom. For a server whose tools are missing, open `/mcp`. To see which allow and deny rules currently apply, run `/permissions`. When you suspect that managed settings are involved, `/status` confirms whether they are in effect.